A bakery's PHP website takes cake orders through a small chat box, and every turn it sends to Claude is a plain associative array. The developer has heard that messages are now split into one class per role, and she wonders whether to rewrite the arrays or strip the speaker out of them.

Neither step is needed. In the PHP SDK for Claude API version `2026-10-21`, messages written as arrays don't change, and each one still needs its `'role'` key:

```php
['role' => 'user', 'content' => 'A lemon cake for twelve, please']
```

Write the role as a string. An array whose `'role'` is a `Role` enum case still works, but PHPStan now reports it.

If she later prefers objects, the message classes, such as `UserMessageParam`, are in the `Anthropic\Messages` namespace. Their beta counterparts, such as `BetaSystemMessageParam`, are in `Anthropic\Beta\Messages`.